**Q: Is there a way to tell from Terraform that a memory in my memory store has changed without pulling down its whole text?**

Two read-only attributes of the Anthropic Terraform provider's `anthropic_beta_bedrock_memory` data source serve that purpose. `content_size_bytes` is a Number giving the size of the memory's `content` in UTF-8 bytes, and `content_sha256` is the SHA-256 digest of those bytes.

Both are always set, regardless of the `view` argument. With `view = "basic"` the `content` attribute is `null`, yet the size and the hash are still populated, so you can detect changes without fetching the content.

```hcl
data "anthropic_beta_bedrock_memory" "notes" {
  memory_store_id = "memstore_..."
  memory_id       = "mem_..."
  view            = "basic"
}

output "notes_hash" {
  value = data.anthropic_beta_bedrock_memory.notes.content_sha256
}
```